**The problem and solution in the Form Completion Assistant guide**

The Form Completion Assistant guide, part of the partner-built Zoom plugin in Anthropic's knowledge-work-plugins repository, opens with a problem and a solution. The problem is "High form abandonment rates due to complexity, confusion, or lack of confidence in data entry." The solution is to implement the Zoom Cobrowse SDK, which provides real-time visual guidance while privacy masking protects sensitive customer data. Two related skills are listed alongside: Zoom Cobrowse SDK and Customer Support Co-Browsing.